An academic pharmacist has developed a nasal form of a medicine already sold as an injection, and she wants to see how earlier sponsors got similar changes approved. In the clinical-trial-protocol skill, part of Anthropic's anthropics/healthcare GitHub repository, a change of dose, route, indication or formulation to an approved product leads to the 505(b)(2) research track.

There the skill has Claude query Drugs@FDA, the FDA database of approved drugs, labels and reviews, for similar approved products. Four things are extracted: the approval history for the condition or indication, the changes from the reference product that required new data, the bridging study designs used in precedent 505(b)(2) applications, and prior 505(b)(2) approvals for the same type of modification. For her, that last item means earlier approvals of a route change. The resulting protocol is preliminary and requires professional consultation.